Parallel tool calling, meaning several tool requests in a single response, is what Claude Fable 5.1 on the Claude API usually does when a request names several things to fetch. The pattern can change in coding and computer-use loops. Custom coding agents, bash-and-editor harnesses and computer use often leave the next independent calls implied by the task, with nobody asking for them by name. Under those conditions Claude Fable 5.1 might issue the calls one per turn.